**Q: What ends up in HubSpot when `crm-autopilot` logs a call? I'm mostly curious where the duration and time come from.**

The duration comes from the calendar, and the time is the event's start. On its call path, the `crm-autopilot` skill in Anthropic's Small Business plugin logs a HubSpot Call engagement, the activity type `CALL`, with four fields: `hs_call_title` is the event title, `hs_call_body` is a summary, `hs_call_duration` is taken from the calendar, and `hs_timestamp` is the event start. The call is associated with the contact or contacts and with the deal.